An analyst who wants a single view of a stock, covering what analysts expect, how the company has performed financially, how its price has moved and what the wider economy looks like, can get it from one command. In Anthropic's `anthropics/financial-services` GitHub repository, the partner-built LSEG Financial Analytics Plugin provides this as `/research-equity`. Drawing on LSEG quantitative analytics, historical pricing and macroeconomic data tools, it combines consensus estimates, historical financials, price performance and macroeconomic context into a comprehensive equity research snapshot.